# Reference card: starting and iterating a tool runner in Go, with C# alongside

The tool runner (beta) in the Claude SDKs handles the agentic loop: it runs tools when Claude calls them and manages conversation state. For human-in-the-loop approval, custom logging or conditional execution, write the manual loop instead. This card assumes the tools are already defined.

| Step | Go | C# |
|---|---|---|
| Client | `anthropic.NewClient()` | `new AnthropicClient()` |
| Runner method | `client.Beta.Messages.NewToolRunner` | `client.Beta.Messages.ToolRunner` |
| First argument | the tools | `MessageCreateParams` |
| Second argument | `anthropic.BetaToolRunnerParams` | the tools |
| Loop | `for message, err := range runner.All(ctx)` | `await foreach (var message in runner)` |

**Go setup.** Import `github.com/anthropics/anthropic-sdk-go/v2` for the client and `github.com/anthropics/anthropic-sdk-go/v2/toolrunner` for the tool helpers. The `ctx` value comes from `context.Background()`.

**Go parameters.** The request settings sit one level down, in the `BetaMessageNewParams` field:

```go
runner := client.Beta.Messages.NewToolRunner(
	[]anthropic.BetaTool{getWeather, calculateSum},
	anthropic.BetaToolRunnerParams{
		BetaMessageNewParams: anthropic.BetaMessageNewParams{
			Model:     anthropic.ModelClaudeOpus5_6,
			MaxTokens: 1024,
			Messages: []anthropic.BetaMessageParam{
				anthropic.NewBetaUserMessage(anthropic.NewBetaTextBlock("What's 15 + 27?")),
			},
		},
	},
)
```

The tools form a `[]anthropic.BetaTool` slice and lead the call. A user turn is assembled from the inside out: `anthropic.NewBetaTextBlock` makes the text block, and `anthropic.NewBetaUserMessage` makes the message.

**C# counterpart.** The order flips, with parameters ahead of tools:

```csharp
var runner = client.Beta.Messages.ToolRunner(
    new MessageCreateParams
    {
        Model = Model.ClaudeOpus5_6,
        MaxTokens = 1024,
        Messages = [new BetaUserMessageParam { Content = "What's 15 + 27?" }],
    },
    [getWeatherTool, calculateSumTool]
);
```

**Iteration.** Go's `runner.All(ctx)` yields a message and an error together, so test `err` on every pass before using `message`. The C# loop yields only the message.